An internal helpdesk assistant at a large company has grown to several hundred tools covering printers, room booking, software licenses and more. A typical question needs two or three of them, yet every definition occupies Claude's context window. The developer has begun writing a keyword matcher that guesses which tools to send with each request.

The Claude API has a server-side tool for this job, the tool search tool. It lets Claude dynamically discover tools from a large library without loading all the definitions into the context window. It suits applications with many tools where only a few are relevant to any given request, which describes this helpdesk.

With tool search, Claude finds what it needs from the library on its own, so the application does not have to guess. Discovered schemas are appended to the request, which also preserves the prompt cache.